**Data, illustration, AI and lab servers in the Bio-Research plugin**

Among the MCP servers (data sources and tools) in Anthropic's Bio-Research plugin are four from Sage Bionetworks, BioRender, Owkin and Benchling. Sage Bionetworks offers collaborative research data management under the placeholder `~~data repository`. BioRender covers scientific illustration creation as `~~scientific illustration`. Owkin supplies AI for biology, covering histopathology and drug discovery, as `~~AI research`. Benchling is a lab data management platform listed as `~~lab platform`.